**Trying it from a terminal first**

Before writing any application code, an engineer on a library-catalog search tool wants to see with one shell command what evidence comes back for the event at position 41.

An inclusion proof shows that an event is in the organization's Access Transparency transparency log, a beta feature for eligible customers. It comes from the Compliance API, using the same key and scope as the Activity Feed. With that key in an environment variable, curl fetches it:

```bash
curl --fail-with-body -sS -G \
  "https://api.anthropic.com/v1/compliance/transparency_log/inclusion" \
  --data-urlencode "leaf_index=41" \
  -H "x-api-key: $ANTHROPIC_COMPLIANCE_ACCESS_KEY" \
  -H "anthropic-version: 2026-10-21"
```

The `-G` flag makes curl send `leaf_index` as a query parameter on a GET request. For another event, the engineer replaces `41` with the `transparency_log_leaf_index` found on that Activity Feed event. The JSON reply includes the proof hashes and the checkpoint, the signed statement they verify against.